During testing, a QA analyst notices that some custom messages in her team's Windows video app seem to vanish, and the logs say nothing. She asks how the app can tell whether a send call worked. In the Zoom Video SDK for Windows, `sendCommand` on the command channel, the feature for custom data between participants, returns a `ZoomVideoSDKErrors` value. The example in the Zoom plugin from Anthropic's knowledge-work-plugins repository checks that value: `ZoomVideoSDKErrors_Success` counts as a successful send and returns true, and anything else prints the error code and returns false.

```cpp
ZoomVideoSDKErrors err = m_cmdChannel->sendCommand(nullptr, command.c_str());
if (err == ZoomVideoSDKErrors_Success) {
    std::wcout << L"Sent to all: " << command << std::endl;
    return true;
}

std::cout << "Send failed: " << err << std::endl;
return false;
```

With this check, failed sends appear in the log. The example also lists delivery as best effort, not guaranteed.